# Decision Guide: Which Win-Back for Which Customer

The review-reputation skill in Anthropic's Small Business plugin matches the strength of a win-back offer, meaning an approach to a customer who has stopped ordering, to the customer's segment. The questions below follow its guidance.

**Did the customer leave a negative review and then stop ordering?** The skill calls this pairing the strongest churn signal and flags such customers at the top of the list, whatever their value. They told the business exactly what was wrong, so the fix is known and they are the most winnable.

**Which segment fits?** The skill lists what usually works:

| Segment | What usually works |
|---|---|
| High value, left a bad review | A personal call. No offer up front — the apology is the offer |
| High value, no complaint | A note from the owner, naming the last job |
| Mid value, seasonal business | A timely reminder, no discount needed |
| Low value, one-time buyer | A single low-cost offer, then stop |

**Has the owner said what is on the table?** If not, Claude is to ask before drafting: a discount or free check-up, a personal note with no offer, or a call from the owner. A discount, credit, free service or priority slot is never to be made up. The skill's sample question recommends a call for the highest-value names, because an email to someone who spent USD 9,000 reads as a mailing list.

**Has one attempt already gone unanswered?** Then no more are sent. According to the skill, second and third attempts to a silent customer harm the brand, and by email they also harm deliverability for everyone else.